Kwame's property-management assistant, built on the Claude Messages API, has separate tools for a unit's rent, lease end date, tenant, and floor area, plus one for maintenance tickets. He has polished their wording twice, and questions about a unit still trigger an unpredictable mix of calls.

A good description can't help much when several tools do nearly the same job, because Claude has to guess which ones a question needs. The fix is to combine the overlapping tools into one, with a parameter that says what to return. Kwame's four unit tools become a single `lookup_unit` tool whose `input_schema` (its parameter list) includes:

```json
"fields": {
  "type": "array",
  "items": {
    "type": "string",
    "enum": ["rent", "lease_end", "tenant", "area"]
  },
  "description": "Which fields to return. Omit to return everything."
}
```

The maintenance tool does a different job, so it stays separate. Five tools become two.